A banker preparing a company profile sees a warning that one saved data file is missing, and wonders whether the whole job has stopped.

It has not. In Step 3c of the S&P Global tear-sheet skill (anthropics/financial-services repository), Claude reads each intermediate data file in a separate read operation before generating the document and prints a verification summary. Part of the skill's example reads:

```
=== Tear Sheet Data Verification ===
company-profile.txt: ✓ (12 fields)
financials.csv:      ✓ (36 rows)
relationships.txt:   ⚠ MISSING
```

The skill calls this a soft gate. If a file expected for the current audience type is missing or empty, Claude prints a warning but continues. The tear sheet handles the gap with "N/A" labels and by skipping sections, while the warning gives the banker visibility into what data was lost.